Tool calls and their results appear alongside user prompts and assistant responses, in sequence, in the record of a single conversation with Claude. That conversation is called a session, and the ordered record is its transcript. Claude Enterprise organizations retrieve transcripts from the Compliance API session endpoints, which support data loss prevention (DLP) enforcement and electronic discovery (eDiscovery) exports.